# Questions and answers: approvals and control in Claude Desktop

*These answers cover v19.9903.0 and v19.9903.1, both released on 2026-12-10. "3P" marks third-party deployments.*

**Why did web searches stop prompting in Cowork and Chat?**
In 3P deployments, v19.9903.0 let web search through the organization's own search provider run without asking. An administrator keeps the prompt by setting `WebSearch` to `ask` in `builtinToolPolicy`.

**Can an administrator take away "Always allow" for connector tools that write?**
Yes, outside Code. Setting the 3P key `mcpWriteToolsAlwaysAllowEnabled`, new in v19.9903.0, to `false` removed that choice for connector tools not marked read-only. Previously saved approvals for those tools stopped applying there, with scheduled tasks as the exception.

**Did Claude publish to SharePoint without asking?**
Not by default. The built-in Microsoft 365 connector in 3P deployments gained SharePoint lists and HTML pages in v19.9903.0, where `scope` allowed them, and Claude asked before it changed or published anything. Setting `sharepoint_get_lists` to `blocked` in `toolPolicy` turned off both.

**Does Code's sandbox contain the iOS Simulator tools?**
No. Claude's simulator tools run outside it. The 3P key `iosSimulatorEnabled`, added in v19.9903.0, is off by default and shows the simulator in Code on macOS 15 or later with Xcode.

**How does someone halt background agents that are using their apps?**
With Stop. Version 19.9903.1 extended Stop in Code sessions to end that use, and added a Stop button that shows while it is happening.